Search indexing for a city-tourism concierge runs in Java: it reads the role and body of every message sent to Claude, and calls a few underscore-prefixed accessors too. On SDK v3, adopted for API version `2026-10-21`, the role lookup compiles while several other lines fail.

`MessageParam` is now a union of user, assistant and system classes, which affects reading as follows:

- `role()` is unchanged.
- `content()` returns a `MessageContentParam`. On `BetaMessageParam` it returns an `Optional<BetaMessageContentParam>`, because a beta system message can have no content, so the indexer must handle an empty value.
- `_role()`, `_content()`, and `_additionalProperties()` moved to the role's class, which `asUser()`, `asAssistant()`, or `asSystem()` returns.

```java
// v2
message._additionalProperties();

// v3, for a user message
message.asUser()._additionalProperties();
```